**Monitoring the health of a federation issuer's JWKS endpoint**

Anthropic fetches a federation issuer's signing keys periodically and in the background, a process called automatic JWKS polling. An organization that wants to monitor whether the JWKS endpoint is healthy can look at a summary of the latest fetches. The Claude platform's beta organization API provides that summary in the fields of an object that reports the polling status for the issuer, and the object is named `BetaFederationIssuerPollStatus`.